**Q: Roots is deprecated in MCP. How do I tell a server which folder to work in now?**

Revision 2026-07-28 of the Model Context Protocol (MCP) specification deprecated Roots (SEP-2577) and suggested three ways to pass directories or files instead: tool parameters, resource URIs, or server configuration. For example, a tool that searches a project can accept the directory as one of its parameters, or the folder can be set in the server's configuration. If you have an existing implementation, Roots stays fully functional during the deprecation window, although it is scheduled for removal. A new implementation should skip Roots and use one of those three routes.